**Diagnosing a `400` on a session request that 0.18.0 accepted**

Client code that ran cleanly on 0.18.0 and now receives `400` from self-hosted Claude Managed Agents 0.20.0 may be hitting one of two rules. Count the events first: 51 or more in one request exceeds the 50-event limit, and sending smaller batches resolves it. Next, check whether the request updates a session to take away an MCP (Model Context Protocol) server. Such an update fails when the toolset is left in place, and the agent can still use the server afterward. Resend it with the MCP server and its toolset removed together.